**Small annoyance: when our people sign in with Google in Claude Desktop, they have to pick an account first and only then land on our company login page. Can we smooth that out?**

Set `inferenceVertexOAuthLoginHint`, which the app labels "Google OAuth login hint". This Vertex key in Claude Desktop on 3P is a string and has existed since 1.12603.0. It pre-fills Google's account chooser and forwards the user to your federated identity provider (IdP).

The value can contain the placeholder `{username}`, which expands to the user's OS login name, so one setting can serve many users. If login names match the first part of your account addresses, a value could look like this:

```
{username}@example.com
```